Reading the per-session secret from standard input is the dispatch script's own job when the `ant` CLI polls a self-hosted Claude Managed Agents environment. The filter `jq -r '.secret // empty'` pulls it out of the work-item JSON, and the script passes it to that one session's sandbox as `ANTHROPIC_WORK_SECRET`, keeping it out of logs. The step is necessary because the variable is not set for scripts spawned by `ant beta:worker poll --on-work`.

```bash
work_item="$(cat)"
secret="$(printf '%s' "$work_item" | jq -r '.secret // empty')"
```